A broken handshake or signature in a Zoom RTMS integration is commonly caused by reading the wrong ID field, since the correct field depends on the Zoom product. That warning comes from the RTMS 5-Minute Preflight Runbook in the partner-built Zoom plugin for Claude. Under its product-specific rules, a Video SDK integration should use `session_id`, while an integration for Meetings or Webinars should use `meeting_uuid`. Stream context comes from a further payload field, `rtms_stream_id`.